Overnight, a job queue at a résumé-polishing service resent one rejected request hundreds of times against a career center's Claude organization. In the morning, finance wants to know who owes what, and engineering wants to know whether more patience would have worked.

On cost, Claude Platform OAuth linked billing (beta) is clear: a request that the Claude API refuses before Claude starts a reply bills no one, neither the service nor the customer.

On retries, the queue gained nothing. After a `402` or `403`, sending the same request again doesn't help while the cause lasts, so mark such jobs as blocked and look into the error code. The exception is a new connection, the record tying the customer's organization to your user profile. It can take about 10 seconds after the code exchange, so wait until then and send the request once more.